Absence-based alerts, which fire when an expected activity is not found, do not suit Security posture data in a security information and event management (SIEM) system. An activity that you have not stored may be late, or the change may be one that the Compliance API Activity Feed does not record. Write each rule so that it fires on an activity you stored. Comparing stored activities with current Security posture results is done as a separate check.